AI Fluency for Scientists (beta) on Claude Academy sets out three abilities that learners should have by the end. They can get help analyzing sensitive data without sharing that data. They can ask for answers that they are able to check, with the code, assumptions and sources shown. They can also hand off a whole workflow and test whether the result can be trusted.